A cloud administrator at a film-festival ticketing company is writing an IAM role for the two engineers who build its programme-recommendation bot. They need to get into Anthropic's web dashboard, and the administrator wants to know exactly which permission opens it.

On Claude Platform on AWS, the Anthropic-operated Claude API billed through AWS Marketplace, access to the Claude Console is federated through AWS IAM. The role needs this permission:

```
aws-external-anthropic:AssumeConsole
```

Each engineer assumes that role, opens the **Claude Platform on AWS** service page in the AWS Console, selects **Admin** or **Developer**, and clicks **Sign in**. The AWS Console issues a JWT, a signed token, and redirects the browser to `platform.claude.com`. The administrator's instructions should therefore point engineers at the AWS service page as their starting point.